**In my old tool-use handler, `stop_reason` alone drove everything. Is that enough now that Claude's code calls my tools?**

No, read `caller` as well. In programmatic tool calling on the Claude API (code execution tool `code_execution_20260120` or later), each `tool_use` block has a `caller` field recording where the call came from. Claude's code is paused and waiting for your client when two signals appear together: `stop_reason` is `"tool_use"`, and a `tool_use` block's `caller` names a code execution version.

```json
"caller": {"type": "code_execution_20260120", "tool_id": "srvtoolu_abc123"}
```

Checking both fields is how you separate a pause from a code execution that has completed. A traditional call shows `"caller": {"type": "direct"}`. Keep handling that case, because `allowed_callers` does not hard-block direct calls to any tool you define.